Search-heavy Claude API requests can spend many tokens on material that has nothing to do with the question, because basic web search puts every result into the context window. Screening the results with code first avoids this. Claude 4.6 and later models and Claude Mythos Preview can write and run that code, keeping only what is relevant. The capability is called dynamic filtering, and it comes with web search tool version `web_search_20260209` or anything newer.